Reading from and making changes to Upbound Hub, the central API of an Upbound Platform deployment, are both handled by one skill in the Claude marketplace. The description of that skill opens with the words "Query and mutate Upbound Hub", which name the two kinds of operation. It ships as part of the Upbound plugin, a set of skills for the Upbound Platform, and it is called `upbound-hub`.